**Would switching to `search_result` blocks or `output_format` get around the schema conflict?**

*The Claude API rejected my request with `document` citations plus `output_config.format`. I'm thinking of trying the older `output_format` parameter, or sending the material as `search_result` blocks.*

Neither change helps. The rule covers both block types and both parameters: once citations are enabled on any `document` or `search_result` block, including `output_config.format` or its deprecated predecessor `output_format` produces a 400 error.

The conflict is structural. Structured outputs hold the response to a strict JSON schema, while citations need citation blocks interleaved with the text, and the two requirements can't both be met. Pick one per request. If you need fields and evidence together, keep citations, drop the format parameter, prompt for one line per field, and parse those lines in your own code.